**Connect workload** is the option on the Claude Console's Workload identity page (`platform.claude.com/keys/workload-identity`) that launches guided setup of Workload Identity Federation. In a single flow, the wizard creates the federation issuer, the service account and the federation rule, and afterwards verifies the connection end to end. The same resources can be managed programmatically with the Admin API, which has separate API references for service accounts, federation issuers and federation rules.